**Assistant turn, tool results, then maybe a reminder**

Each pass of Anthropic's Python loop for prompting a silent Claude agent adds to the history in a fixed sequence. The assistant's content goes first, and the loop ends there if Claude requested no tool. Tool results (`results`) follow in a user message. A reminder comes after those, once five steps have been silent and fewer than three reminders were sent; sending it clears the silent count and bumps the reminder count. The thresholds are `QUIET_LIMIT` and `MAX_REMINDERS`, and the reminder is a turn-scoped system message (beta `mid-conversation-system-clear-at-2026-08-21`).

```python
QUIET_LIMIT = 5
MAX_REMINDERS = 3

# inside the loop
messages.append({"role": "assistant", "content": response.content})
# ... build results from the tool_use blocks ...
if response.stop_reason != "tool_use":
    break
messages.append({"role": "user", "content": results})
# ... update quiet_steps ...
if quiet_steps >= QUIET_LIMIT and reminders < MAX_REMINDERS:
    messages.append(
        {"role": "system", "content": REMINDER, "clear_at": "next_user_message"}
    )
    quiet_steps = 0
    reminders += 1
```